"Agent" has a precise meaning in Claude Managed Agents (beta). It refers to a definition with five parts: the model, the system prompt, the tools, the MCP servers and the skills. The word does not refer to the running instance, which is called a session, or to the configuration for where that instance runs, which is called an environment.